A missing body in the Anthropic TypeScript SDK's HTTP logs can be expected behavior. Even at its most verbose, the SDK skips the body of a file being uploaded or downloaded, of an error response it goes on to retry, and of a streamed response. The one streaming exception is an unparseable event, which does appear. Request and response headers and most other bodies are recorded at this setting, the `'debug'` log level.